**What do I actually gain by leaving tool selection on automatic instead of forcing a call?**

Compatibility and room for reasoning. In the Claude Messages API, `tool_choice: {"type": "auto"}` is accepted by every model, including Claude Fable 5.2 and 5.1, Mythos 5.2 and 5.1, Opus 5.6 and 5.5, and Sonnet 5.6 and 5.5, which answer forced tool use (`any` or `tool`) with a 400 error. It also lets Claude think or explain before it calls a tool. On a model that accepts forcing, such as Claude Opus 5, a forced response opens with the `tool_use` block and has no explanation first and no `thinking` block. What you give up is certainty, since under `auto` Claude can reply without calling a tool.